A developer on a meal-planning assistant has Claude build a store of household preferences from a prompt. He generated one reference store, compares every prompt edit against it, and considers rebuilding it a waste of time because rescoring barely moves the number.

One recorded hillclimb, an edit-and-rerun loop against a fixed eval, shows the risk. Three builds of the same unchanged prompt spanned about 7 points, while rescore noise was near ±1.4 on the train mean, the average over the cases read while iterating. Every edit had been compared against a single baseline build, and the loop could not tell any of them from the default.

For his Claude-powered app, the fix is to rebuild the baseline store two or three times with the prompt unchanged before round 1 and score each build identically. An edit has to beat that spread.